A chat assistant for email drafts or research is the starting point for most firms. The ones that climb higher on the maturity ladder link Claude to the systems their teams work in and entrust it with work of greater complexity. Along the way, employees who once used Claude for single tasks become fluent enough to run several workflows in parallel. This account of the progression comes from Anthropic's guide "The AI Investment Firm".